**`--features admin` for the `anthropic` Rust package**

`--features admin` is the flag that switches on the Admin API methods when adding the Anthropic Rust SDK to a project. Those methods are needed for tasks such as registering an Amazon S3 bucket for customer-owned storage, a feature of Enterprise Frontier Safeguards (EFS), which is in beta. The full command is:

```bash
cargo add anthropic --features admin
```